**Which way of accessing Claude gets me the newest models and features directly?**

That is the first-party Claude API, the RESTful API at `https://api.anthropic.com`. It gives you direct access to the latest Claude models and features. Anthropic handles both your billing and your support, so your relationship is with Anthropic itself. The first-party API is the best fit in three cases: you are building a new integration, you want full feature access, or you want to work with Anthropic directly. The alternative is reaching Claude through a cloud platform on AWS, Google Cloud, or Microsoft Azure, where feature availability varies from one platform to the next.